Gardeners chatting with a plant-care app mostly ask things like when to water a fern. Now and then one uploads a long description of a dying tree and wants a diagnosis. Running the whole chat at high intensity makes the easy answers slow, and running it low shortchanges the hard ones. Per-message effort on the Claude API fits this mix. Effort sets how many tokens Claude spends, and the per-message form varies it between user turns while keeping the cached prefix, the already-processed start of the conversation held in the prompt cache. The developer keeps effort low for routine turns and raises it only for the diagnosis turn, with no cache break. When a change takes effect and what restrictions apply are on the feature's documentation page; settings that turn thinking off may not combine with it.